`cacheScope: "private"` in a Model Context Protocol (MCP) `ListToolsResult` (schema 2026-07-28) limits where a `tools/list` response can be reused. The response MAY be cached, but only for reuse within the same authorization context. Caches MUST NOT be shared across authorization contexts; a different access token, for example, requires a different cache. Sharing across contexts is permitted only under the other value, `"public"`.